**Locking runner pods to one destination**

At a logistics startup, a DevOps lead has Claude Code self-hosted runners in the `claude-runners` namespace. He wants them to talk to one address and accept nothing except monitoring's health checks.

With the self-hosted Agent Proxy (public beta), the runner egress rule does this. On Kubernetes it is a NetworkPolicy, which needs a network plugin that enforces ingress and egress policies, over IPv6 too. He saves it as `runner-egress.yaml`:

```yaml
apiVersion: networking.k8s.io/v1
kind: NetworkPolicy
metadata:
  name: claude-runner-egress
  namespace: claude-runners
spec:
  podSelector:
    matchLabels:
      egress: agent-proxy
  policyTypes: [Ingress, Egress]
  ingress:
    - from:
        - namespaceSelector:
            matchLabels:
              kubernetes.io/metadata.name: <monitoring-namespace>
      ports:
        - port: 8080
          protocol: TCP
  egress:
    - to:
        - ipBlock:
            cidr: <proxy-ip>/32
      ports:
        - port: 8443
          protocol: TCP
```

After filling in the placeholders, he runs `kubectl apply -f runner-egress.yaml` from a shell with cluster access. Pods labeled `egress: agent-proxy` then reach only the proxy on TCP 8443 and accept only monitoring traffic on TCP 8080, provided no other policy allows them more.